**Some of my Claude API requests are plain chat and some include tools. When does the automatic tool prompt drop out of the token count completely?**

It drops to 0 additional system prompt tokens when the request provides no `tools` and the tool choice is `none`. The tool use system prompt is the text that the Claude API adds on its own to enable tool use, and its per-model sizes assume that at least one tool is provided.

The detail that trips people up is a request that still lists a tool while setting `tool_choice` to `none`. The per-model count applies there, and it equals the count for `auto`. On Claude Sonnet 5.6 that is 285 tokens.